Henrik handles software budgets for a logistics firm. He hears that the assistant in the company's Slack now reads much more of each channel, and he wonders whether the bill will climb or the team will hit its caps sooner.

The product is Claude Tag, which adds Claude to Slack channels, and Anthropic addressed cost when it announced the update on August 13, 2026. It said the update "comes at no additional cost today." Anthropic acknowledged that holding more context does increase Claude Tag's usage, but stated that the additional context Claude Tag holds does not count toward usage or spend limits on any plan.

The word "today" matters for Henrik's notes: the statement describes pricing at the time of the announcement. As of that date, he had no extra charge to add for the wider context.